`GET /v1/files/{id}/content` is the Download endpoint of the Claude Platform Files API. It fetches the contents of the file with the given ID, which is how output that a Claude Managed Agents agent wrote to `/mnt/session/outputs/` is retrieved. The matching SDK method is in the beta namespace and returns a `Response` object (TypeScript-style syntax):

```ts
const response = await client.beta.files.download(id); // Response
```